**Worked example: three organizations and the Claude Security launch offer**

Claude Security, Claude's vulnerability-scanning capability, is in beta on Enterprise plans. Its launch offer grants Claude Enterprise organizations, including those that purchased through AWS Marketplace, up to $25,000 in promotional credits in each of two consecutive months, through December 31, 2026. A month runs from the organization's start date to the same date the following month.

*Organization A already had Claude Enterprise on October 21, 2026.* Its start date is October 21. Month one ends November 21 at 00:00 UTC and month two ends December 21 at 00:00 UTC. Suppose it uses $18,000 in month one. The remaining $7,000 does not carry over, so month two still has up to $25,000.

*Organization B has the same start date but runs nothing until December 1.* The months pass whether or not Claude Security is used, so B has lost its first month and has until December 21.

*Organization C signs up for Claude Enterprise on November 20, 2026.* It starts that day and its first month runs to December 20. The second month is cut short, because the offer closes at the end of December 31, 2026 (UTC). Any organization signing up after November 1, 2026 gets less than two full months.

None of the three has to enroll. Credits apply automatically to usage in the new Claude Security experience, including projects moved into it, while scans in the earlier version were charged as usual. Admins can check the promotional balance in Organization Settings > Usage under **Services**, or in Organization Settings > Claude Security under **Spend limit**.